A backend developer, Theo, connected an internal inventory API so Claude could look up stock levels from Slack. The token he supplied can also delete records, and he has been writing "never delete anything" into the channel's instructions as a safeguard.

Claude Tag can restrict the credential itself. A connector's credential is already limited to its allowed websites, and after it's saved it can be narrowed further. Someone with the **Owner** role or the **Claude Tag Admin** permission opens the connector's page from the **Claude's connectors** tab in **Organization settings > Claude Tag**, finds the credential in the **Access from** table, and selects **Edit** from the row's **⋮** menu. Where the credential has an allow rule, the **Edit connection** dialog restricts it by HTTP method and path. For the inventory API, that could mean allowing `GET` but not `DELETE`.